**Thinking off to save tokens on UI automation?**

*Rule of thumb on my team: no thinking when cheap, `max` when accuracy counts. Does that hold for computer use on the 4.6 models?*

Neither half holds for Claude Sonnet 4.6 or Claude Opus 4.6 with the `computer_20251124` tool, the version that these models use with a beta header. Anthropic's internal benchmarking suggests the following `effort` choices:

- `medium` is the default to reach for, with the best accuracy-to-cost ratio.
- `max` is worth avoiding, because it costs more tokens without improving accuracy on UI tasks.
- `low` is a strong option for cost-sensitive loops. On these two models it produces fewer output tokens than turning thinking off entirely, since fewer mistakes lead to fewer retries.